**After a long outage on our own Enterprise Frontier Safeguards bucket, can support dig the missing objects out of some backup on Anthropic's side?**

No such copy exists. With customer-owned storage in Enterprise Frontier Safeguards (EFS, in beta), a write that fails against your bucket is retried, but the data is never redirected to Anthropic-managed storage. By about 72 hours after the request, Anthropic stops retrying and deletes the data, and nobody can recover it, including Anthropic. The safe margin is shorter than 72 hours: restore the bucket within about 46 hours of the request and keep each workspace on it, or the data can be lost. Tell your Anthropic account team about a failure as soon as you notice it, while retries are still running.